**Q: When Haiku 4.5 showed up in Claude Code, I assumed Bedrock and Vertex users got it automatically like everyone else. Is that how it went?**

No. Claude Code 2.0.17 added Haiku 4.5 to the model selector, but the third-party providers, Bedrock and Vertex, were not automatically upgraded yet at that release. Users on those providers could upgrade manually by setting `ANTHROPIC_DEFAULT_HAIKU_MODEL`.

The Haiku 4.5 option in 2.0.17 also involved two models. It automatically used Sonnet in plan mode and Haiku for execution, an arrangement that Anthropic's changelog calls SonnetPlan and that was the default. A few versions later, Claude Code 2.0.21 added Haiku 4.5 as a model option for Pro users.